**We run a secret scanner from a Claude Code hook before commits. What do I do so a commit doesn't slip through when the scanner crashes or hangs?**

Add `onFailure: "block"` to the hook. On events such as `PreToolUse`, which fires before a tool call, that setting makes a crash or a timeout stop the action too. With the scanner down, the commit is then blocked instead of going through unscanned, which is the safer result for this kind of check.

Make sure the hook itself is a type suited to enforcement: `command`, `http` or `mcp_tool`. A `prompt` or `agent` hook asks another model to decide, so it can't give you a deterministic rule.